Marisol, a school principal, has a retirement calculator that gives her one number assuming steady returns every year. She suspects real life will be messier and wants to know where her plan could fall apart.

Claude Opus 5.5 suits this job. Rather than producing a single projection, it runs a personal financial plan against a full range of possible outcomes, follows how each risk spills over into the other parts of the plan, and builds a working model that Marisol can adjust on her own. She describes her situation, uploads her financial documents, and asks what could break.

One limit matters: the results rest on the documents and inputs she supplies. Before she changes anything, she should take the strategies Claude suggests to a qualified financial professional, such as a fee-only financial planner or a CPA.